Volunteers who maintain a retired engineers' gear-ratio calculator don't read diffs. Whenever a script gets repaired, the developer writes them a plain summary by hand and would like to stop doing so.

Claude's text editor tool on the Messages API can end with such an account. In a repair of `primes.py`, the application reported a successful `str_replace` (a swap of one string for another), and `claude-opus-5-6` answered with a text-only message whose `stop_reason` was `"end_turn"`. That message located the bug in the `get_primes` function at line 19 and showed both versions of the code:

```python
for num in range(2, limit + 1)
```

```python
for num in range(2, limit + 1):
```

It then gave the cause: Python requires a colon at the end of statements that start a code block, and raises a syntax error without one. The developer can forward that closing text to the volunteers.